**A tool server goes missing from a coding session**

A data engineer added an MCP server for her team's ticket tracker in Claude Desktop. After an update, its tools are gone from the Code sessions she runs on her work computer.

Her administrator's policy is the likely cause. Claude Desktop v5.1231.0 (2026-11-10) changed MCP servers added in the desktop app, desktop extensions included, to follow three things in an administrator's Claude Code managed settings: the MCP allow list, the MCP deny list and the plugins-only setting. The change covers Code sessions on that computer.

She can confirm this by opening the session's MCP list, which says which servers are kept out. If the ticket tracker appears there, she can ask the administrator who maintains those managed settings about it.